**Provisioning, sharing, and publishing** are the three ways a skill reaches other people in a Claude Team or Enterprise organization. Owners provision skills for all users through organization settings. Individuals can share a skill with colleagues if an owner has enabled sharing, or publish it to the organization if an owner has turned on publishing. On Free, Pro, Max, and Ultra plans, each person uploads skills to their own account.